**An old runtime image and an SDK upgrade**

A small logistics company runs its scheduling agent in a container image that was pinned long ago to Node.js 18.12. Its one developer, Hana, assumes that any Node 18 release will do and plans to update only the agent library.

That assumption stopped holding in version 0.3.311 of the Claude Agent SDK for TypeScript. That release changed the minimum supported Node.js version from 18.0.0 to 18.14.0. Node.js 18.12 met the earlier minimum but falls below the new one, as does every release from 18.0.0 up to but not including 18.14.0.

Before Hana moves to SDK version 0.3.311 or later, she should raise the container's Node.js to 18.14.0 or newer. The same check applies to every other place where the agent runs, such as her test pipeline and her laptop.